A university IT department reviews every change as a Terraform pull request, except for its helpdesk agent, whose tool list someone edits with a one-off script. The team wants that list in the same repository as everything else.

The Terraform provider covers the MCP connector of Claude Managed Agents (beta). The toolset for a Model Context Protocol (MCP) server belongs in the `tools` argument of an `anthropic_beta_agent` resource. In HCL, `mcp_toolset` is a key that wraps the settings:

```hcl
tools = [
  {
    mcp_toolset = {
      mcp_server_name = "github"
      default_config  = { enabled = false }
      configs = [
        { name = "get_issue", enabled = true },
      ]
    }
  },
]
```

This version turns every tool off and enables only `get_issue`. Omitting `default_config` and writing `enabled = false` on an entry would instead disable just that tool. The agent must also declare a server named `github`.